Teams on Vertex AI that want faster Claude output have two models with fast mode, Claude Mythos 5.2 and Claude Fable 5.2. Claude Opus 5.6 joins them only if the Fast Mode docs page names it for Vertex, and on any platform it should be treated as lacking the feature until that page lists it. Both AWS routes, Amazon Bedrock and Claude Platform on AWS, offer no fast mode, while Microsoft Foundry and the Claude API do.